A `return_code` of 0 does not prove that every tool call from Claude's script succeeded. In the Claude API's example of a timeout during programmatic tool calling (code calling your tools through `code_execution_20260120` or later), the code is 0 and `stdout` is an empty string, while the failure reads:

```text
TimeoutError: Calling tool ['query_database'] timed out (no response after 270s).
```

Your application may then see the same tool requested again, since models that support the feature, `claude-sonnet-5-6` among them, are given the error and typically retry. The field holding that line is `stderr` on the `code_execution_result`.